# Inbound, outbound and upkeep: how file traffic divides in Claude's Ruby SDK

File operations against the Claude Files API fall into three groups, and the Anthropic Ruby SDK places all of them on one object, `client.files`. From SDK version 1.64.0 onward that object is used with no beta header, because the Files API has left beta. The header `files-api-2025-04-14` belongs to older code, which can be migrated away from it.

**Inbound.** Sending a file starts with `Anthropic::FilePart`, an object that pairs the thing being uploaded with a description of it. The first argument is the material, and the `content_type:` keyword is its MIME type: `"application/pdf"` suits a PDF and `"text/plain"` suits a text file.

```ruby
require "pathname"

file = client.files.upload(
  file: Anthropic::FilePart.new(Pathname("report.pdf"), content_type: "application/pdf")
)
```

The `Pathname` matters, as a plain `String` in that position would be taken as the contents.

**Outbound.** Traffic runs the other way when Claude generates a file and the application wants a local copy. Three steps nest in one line: `download` fetches by ID, `read` extracts the data, and `File.binwrite` stores it in binary mode.

```ruby
File.binwrite(path, client.files.download(file_id).read)
```

The developer decides what `path` is. The file's own name should not be adopted for that purpose.

**Upkeep.** The remaining methods concern files that are already stored. `client.files.retrieve_metadata` looks up information about a file, `client.files.delete` removes one, and `client.files.list` enumerates them. Together with `upload` and `download`, these make up the Files API methods in Ruby.